**Organization-scoped keys with and without `workspace_id`**

Personal keys and service account keys that are scoped to the organization, rather than to one workspace, behave in two ways in the Anthropic Terraform provider:

- Block without `workspace_id`: the key is treated as an organization-level credential.
- Block with `workspace_id`: the key acts in the named workspace and can also manage the organization resources that accept it.

In the second case, the provider stops with an error if the key can't use that workspace.